The redesigned test impact analysis service at Anthropic has stateless listener workers append CI results to a journal in an in-memory data store. According to Sachin Malhotra's article of September 14, 2026, the new design required some fine tuning in two places: the size of that journal and the number of workers. Claude did this tuning largely autonomously. Malhotra reported that the service, which selects the tests to run on each pull request, had remained stable since.